"What complaints show up most often?" is one question a team can bring to Claude about its customer conversations, alongside "Why are we losing deals?" and "What do customers love about our service?" Claude answers such questions by searching, analyzing, and summarizing the conversations, according to the marketplace listing for Quo, the business phone system whose plugin supplies them.